**The `anthropic.lib.tools.mcp` module**

`anthropic.lib.tools.mcp` holds the four helpers of Anthropic's Python SDK that convert Model Context Protocol (MCP) values into Claude API types:

```python
from anthropic.lib.tools.mcp import (
    async_mcp_tool,
    mcp_message,
    mcp_resource_to_content,
    mcp_resource_to_file,
)
```

Each output has its own destination. Tools from `async_mcp_tool` are passed to `client.beta.messages.tool_runner()`. Messages from `mcp_message` and content blocks from `mcp_resource_to_content` go into `client.beta.messages.create()`. File objects from `mcp_resource_to_file` are uploaded with `client.files.upload()`. The helpers are included in the `mcp` extra (`pip install "anthropic[mcp]"`), which requires Python 3.10 or later.